**Keeping a continuation loop from running forever**

*I auto-continue cut-off responses from the Claude Messages API in Python. What should end the loop?*

Two things should end it: a cap on the number of requests, and any stop reason other than `max_tokens`, the value that means the output limit was reached. This version makes at most three requests of 4096 tokens each and appends each response's text block:

```python
def get_complete_response(client, prompt, max_attempts=3):
    messages = [{"role": "user", "content": prompt}]
    full_response = ""
    for _ in range(max_attempts):
        response = client.messages.create(
            model="claude-opus-5-6", messages=messages, max_tokens=4096
        )
        full_response += next(
            (block.text for block in response.content if block.type == "text"), ""
        )
        if response.stop_reason != "max_tokens":
            break
        messages = [
            {"role": "user", "content": prompt},
            {"role": "assistant", "content": full_response},
            {"role": "user", "content": "Please continue from where you left off."},
        ]
    return full_response
```

If the request enables Resumable Messages (beta), this loop can lose text, so use that feature's resume procedure there.